**Reading the event loop line by line: when a Claude Managed Agents client stops listening**

A client that drives a Claude Managed Agents session reads its events from a server-sent events (SSE) stream and has to decide when to leave. This TypeScript loop, built on the SDK's beta sessions API, makes that decision. `handle` stands for the application's own event logic.

```ts
const stream = await client.beta.sessions.events.stream(session.id)
// ...send the kickoff user.message here...
for await (const event of stream) {
  handle(event)                                                // A
  if (event.type === 'session.status_terminated') break        // B
  if (event.type === 'session.status_idle') {                  // C
    if (event.stop_reason.type === 'requires_action') continue // D
    break                                                      // E
  }
}
```

**A.** Every event reaches `handle` before any exit test runs, so the event that ends the loop is processed too.

**B.** Termination is the first of two exits, and it needs no further inspection.

**C.** An idle event proves nothing by itself. Sessions idle briefly with work still ahead: between parallel tool executions, while a `user.tool_confirmation` is outstanding, or until a `user.custom_tool_result` arrives. A `break` placed directly on this line would abandon such turns, which is why the code reads `stop_reason`, the field that explains the idle.

**D.** `requires_action` is the only one of the four `stop_reason.type` values that keeps the loop alive. On a self-hosted sandbox, such an idle with no pending call to answer means that the worker failed, and it must be surfaced instead of waited on.

**E.** The second exit covers the other three values. `end_turn` is normal completion. `retries_exhausted` is a terminal failure, and the client calls `sessions.retrieve()` after the loop to see the error state. `budget_reached` is a pause at the spend cap; leaving is right unless the client intends to change or remove the budget.